**Q: Which goes first in an early removal, the install or its added hosts? Claude Enterprise MCP tunnel, certificate option change.**

The added hosts go first. Remove any added hosts of the first install, then remove the first install using its own name and directory. As part of that removal, an Owner revokes the install's certificate authority (CA), but only if nothing else uses it, because revoking a CA in use makes requests fail. Early removal applies only when the second install needs a CA that isn't on the tunnel yet, another install uses the tunnel's second CA, and no other install except added hosts shares the first install's CA. Otherwise, skip it.